Reading through a sports-league scheduling app, a developer tries to work out which revision of the Claude API its match-report feature talks to. The C# code names a model and a token limit, and nothing else looks like a version:

```csharp
using Anthropic;
using Anthropic.Models.Messages;

AnthropicClient client = new();

MessageCreateParams parameters = new()
{
    MaxTokens = 1024,
    Messages = [new UserMessageParam { Content = "Write a short match report." }],
    Model = Model.ClaudeOpus5_6,
};

var message = await client.Messages.Create(parameters);
```

Every request to the Claude API uses an API version, including this one. With the Anthropic C# SDK, requests use the API version that was current when the installed SDK's major version was released. The answer therefore comes from the project's package reference: the developer looks up which version of the `Anthropic` NuGet package is installed and reads its first number. For example, 13.0.0 is the first SDK version to use API version `2026-10-21`.